**Q: I'm done with a repo and want Claude Code's leftovers for it gone from my machine. What's the clean way, and can I look before deleting?**

`claude purge [path]` deletes a project's local Claude Code state, including transcripts, task lists, debug logs, file-edit history, prompt history lines, and the project's entry in `~/.claude.json`. Preview first with `--dry-run`:

```bash
claude purge ~/work/repo --dry-run
```

Leave out the path and you choose the project from an interactive list. The other flags are `-i`/`--interactive`, which asks you to confirm each item; `-y`/`--yes`, which skips confirmation; and `--all`, which applies the purge to every project.